**Q: In the Sentry autofix quickstart the PR says "Fixes SHOP-1A". My understanding is that this only links to the Sentry issue through Sentry's GitHub integration. Correct? And where do the project settings go?**

Correct. Adding the GitHub integration to the Sentry organization, and adding the repository to that integration, is what makes `Fixes SHOP-1A` link the pull request to the issue. For the rest of the Sentry setup in this `anthropics/claude-quickstarts` project, create a Node project in the organization or pick an existing one. Two values then go to two different places. The project's slug goes in the quickstart's `.env` as `SENTRY_PROJECT`, while the project's DSN goes in the demo app's environment as `SENTRY_DSN`.